Headers beginning with `anthropic-priority-input-tokens-` or `anthropic-priority-output-tokens-` describe Priority Tier token limits in Claude API responses and apply to Priority Tier only. Each prefix takes one of three endings. With `limit`, the header gives the most Priority Tier tokens of that type allowed within any rate limit period. With `remaining`, it gives the tokens left before rate limiting, rounded to the nearest thousand. With `reset`, it gives the RFC 3339 time when that limit is fully replenished.